**To keep my Claude API agent cheap, I compact the conversation after every single turn. Fewer tokens means lower cost, doesn't it?**

Per-turn compaction works against prompt caching, which lets later calls read an unchanged prefix at a fraction of the input rate. Compacting rewrites the message history, and a rewrite invalidates the cache from the point of the edit forward. Doing that on every turn means you keep losing cache hits on the history. Prune previous messages infrequently instead, and leave them as sent between prunes. There is a second side effect to check: if your model runs a preserved thinking check, rewriting history also invalidates every thinking block that comes after the edit.